**Q: If my External Key has no user profile, it should pair with any Claude platform Workspace, even one that does have a profile. True?**

That pairing isn't allowed. In the Claude platform Workspaces API, a key and its Workspace must have the same user profile, or both must have none. A key without a profile and a Workspace with one meet neither condition.

When a request would leave the External Key and the Workspace without the same user profile, the API returns the error `key_profile_mismatch` with HTTP status 400. The check concerns the state after the request. The error's `details` is a `KeyProfileMismatchErrorDetails` object:

```json
{"error_code": "key_profile_mismatch"}
```